Someone who wants to open Claude on a phone, use it at claude.ai in a browser, or share a chat or project with a colleague won't be able to do so once their organization routes the desktop app through its own cloud provider. In that setup the desktop app is the only place Claude runs, on Windows and macOS, with Linux support in beta. These limits apply to Claude Desktop on 3P, the short name for Claude Desktop on a third-party provider.